# Worked example: four calls to renderKPI

The `/build-dashboard` skill in the data plugin of Anthropic's knowledge-work-plugins repository fills a dashboard's headline-number cards (KPI cards) with `renderKPI(elementId, value, previousValue, format = 'number')`. The function writes `formatValue(value, format)` as the card's value and calculates the change as `((value - previousValue) / previousValue) * 100`. The figures below are made up for illustration.

**Growth in the millions.**

```javascript
renderKPI('kpi-revenue', 1320000, 1200000, 'currency');
```

Values of 1e6 or more are divided by a million and shown with one decimal and `M`, and currency always starts with `$`, so the card reads `$1.3M`. The change line reads `+10.0% vs prior period` and takes the class `kpi-change positive`.

**A decline in the thousands.** Take a value of 48200 and a previous value of 50000, with the format left at its default of `'number'`. Values of 1e3 or more (and under 1e6) get one decimal and `K`, which gives `48.2K`. The change is `-3.6% vs prior period`, with the class `kpi-change negative`.

**No movement.** With 840 as both the current and previous value in `'currency'`, the amount is too small to abbreviate. It prints as `$` plus `toFixed(0)`, or `$840`. The `'number'` format would use `toLocaleString()` at this size. A change of zero counts as positive, so the line reads `+0.0% vs prior period`.

**Nothing to compare.** When `previousValue` is missing or zero, `renderKPI` still writes the value but skips the calculation, and the change element keeps its existing text and class.